**Code review: "Fix thinking drops" pull request**

*Context:* The harness calls the Claude API with Claude Fable 5.1. That model has preserved thinking, so changing already-sent history makes later `thinking` blocks fail the signature check.

**Comment 1: split the change.** This PR freezes the system prompt and also stops a cleanup step that removes text from an old user message. Those are two edits at two code sites, and `prefix_diff.py` reports each as its own attribution line. When edits share a request, the line is what we fix and track, not the broader pattern. Please open a separate diff for each.

**Comment 2: rewrite the directory update.** The code still overwrites the opening message when the working directory changes. That edit is deliberate, so it needs an append-only form rather than deletion. Treat the transcript as the source of truth: whatever the model must learn later goes at the tail and is never written into the head. Append a message such as "Primary working directory: /repo/worktrees/x (was /repo)". The cleanup step looks accidental, so simply remove it.

**Comment 3: the evidence is too narrow.** The description cites one conversation that stopped breaking. We decide on the full slice of test conversations, never on one case. For each diff, show that its line vanished from the first-break pair, the two requests where history first diverged.

**Comment 4: rerun the eval.** If the directory change is behavior-affecting, rerun our quality eval. A diff whose line reaches MATCH stays, but one that clears its line and shifts the eval gets recorded and reverted, unless its purpose was safety.